AI Fluency for Scientists (beta), a Claude Academy course, advises preparing before you give an AI your work. It has you plan how you will collaborate with the AI and set rules for what data you feel comfortable sharing. The course also notes that AIs tend to give generic answers unless they have context about your work.